How many blanks in a column are too many? A recruiter asks himself this when he finds the "source of hire" field empty for about one candidate in ten and the salary field empty for about one in three. The `/explore-data` skill in the data plugin of Anthropic's knowledge-work-plugins repository sets two thresholds for the null rate, the share of rows where a column has no value. A column with more than 5% nulls is flagged as a warning. A column with more than 20% nulls is flagged as an alert. By these rules his first field, at roughly 10%, earns a warning, and the salary field, at roughly 33%, earns an alert. The flags belong to the skill's step for identifying data quality issues.